**The twelve strings in `unsafe_categories`**

`unsafe_categories` is a Python list in Anthropic's social media example of content moderation with Claude. It holds twelve strings, each naming a category considered unsafe, in alphabetical order from "Child Exploitation" to "Violent Crimes". The list is a sample, and its entries can be customized for an application.

```python
unsafe_categories = [
    "Child Exploitation",
    "Conspiracy Theories",
    "Hate",
    "Indiscriminate Weapons",
    "Intellectual Property",
    "Non-Violent Crimes",
    "Privacy",
    "Self-Harm",
    "Sex Crimes",
    "Sexual Content",
    "Specialized Advice",
    "Violent Crimes",
]
```